# What must be true before the call: preconditions in Claude Managed Agents (Java)

Several beta calls for Claude Managed Agents in the Anthropic Java SDK depend on a condition that the method name does not reveal. Three are described here.

### Deleting an environment

```java
client.beta().environments().delete(environment.id());
```

*Condition:* no session references the environment. While any session does, the environment cannot be deleted. The alternative is `client.beta().environments().archive(environment.id())`, which leaves the environment read-only and allows its existing sessions to continue.

### Accepting a webhook

```java
var webhookEvent = client.beta().webhooks().unwrap(UnwrapWebhookParams.builder()
    .body(rawBody)
    .headers(Headers.builder().putAll(requestHeaders).build())
    .build());
```

*Condition:* the signature and the timestamp both pass validation. `unwrap` then hands back the parsed event, and otherwise it throws `AnthropicWebhookException`. The caller has two duties. `rawBody` must be the body as it arrived, never a re-serialized copy, and the header map (`Map<String, List<String>>`) must be wrapped in `com.anthropic.core.http.Headers`. The builder class itself is `com.anthropic.core.UnwrapWebhookParams`.

### Authenticating to an MCP server

An agent can declare MCP (Model Context Protocol) servers by URL. The credentials for those URLs are held in vaults.

```java
var session = client.beta().sessions().create(SessionCreateParams.builder()
    .agent(agent.id())
    .environmentId(environment.id())
    .asyncTools(BetaManagedAgentsSessionAsyncToolsEnabledParams.builder().build())
    .addVaultId(vault.id())
    .build());
```

*Condition:* the session attaches a vault that contains credentials for the server URL its agent declares. `addVaultId` on the `SessionCreateParams` builder makes the attachment, and a session may carry one vault or several.